**Counting local sessions per person without a filter**

*I planned to loop over my user IDs and query the Compliance API's local session list once per user. Which parameter takes the ID?*

None does. The local session list has no user filter, and it has no organization filter either. That sets it apart from the remote session list, which accepts `user_ids[]` and `organization_ids[]`. Reverse the loop: retrieve the local sessions, then attribute each one by the `user.id` on the session object. In Python, with `sessions` as the parsed session objects you fetched:

```python
from collections import Counter

per_user = Counter(s["user"]["id"] for s in sessions)
```

The resulting counter is keyed by user ID, which gives you a session count for each person.